**Signs of a successful connection in MCP Inspector version 1**

Tabs labeled Resources, Prompts, Tools, Ping, Sampling and Roots, together with a status of Connected, tell a developer that the Model Context Protocol (MCP) server under test has been connected. Those tabs make up the navigation bar of version 1 of the MCP Inspector, which the Python MCP SDK includes for debugging in the browser. Running `mcp dev` now launches version 2 rather than version 1.